The last property of each array item deserves a look when an array in Claude JSON outputs (structured outputs that return schema-matching JSON) stops after its first item. This can happen when that property is long free text, such as a note. Make it required, allow `null` if the input might lack it, and list a short required property after it. A Python item schema for input that always has a note:

```python
item_schema = {
    "type": "object",
    "properties": {
        "note": {"type": "string"},
        "priority": {"type": "string"},
    },
    "required": ["note", "priority"],
    "additionalProperties": False,
}
```